A wedding-planning service uses non-blocking Java calls to show Claude's draft of a toast as it is written, then stores the finished draft. In testing, the storing step runs too early, because the line after the subscription executes while text is still coming in.

For an asynchronous stream, the Anthropic Java SDK's `MessageAccumulator`, which assembles stream events into one `Message`, belongs inside the `subscribe()` callback. The code then waits with `.onCompleteFuture().join()` and only afterward calls `message()`:

```java
MessageAccumulator messageAccumulator = MessageAccumulator.create();

client.async().messages()
    .createStreaming(createParams)
    .subscribe(event -> messageAccumulator.accumulate(event).contentBlockDelta().stream()
        .flatMap(deltaEvent -> deltaEvent.delta().text().stream())
        .forEach(textDelta -> IO.print(textDelta.text())))
    .onCompleteFuture()
    .join();

Message message = messageAccumulator.message();
```

The text extraction chains directly onto `accumulate(event)`, so one expression records the event and prints its text. `createParams` is a `MessageCreateParams`, and `IO.print` follows JDK 25 style.